**Does the CTO at Brainlabs actually use Claude Cowork himself, or did he just roll it out to everyone else?**

He uses it himself. Ben Vincent, CTO of the media agency Brainlabs, uses Claude Cowork as his own ideation tool. In Anthropic's case study of the agency, he described having "a bunch of random ideas that I never have the time to explore." Cowork gave him a way to hand those ideas off. In his words: "Now I can write the idea down in Cowork, and Claude will go investigate, build me a document, and I have all the information I need." He records the idea, and Claude does the investigation and returns a document he can work from.